**Q: Does every developer on my team have to go through the Marketplace subscription for Claude on Google Cloud?**

No. Getting the project ready for Claude Models on Google Cloud (Anthropic managed) happens once, and an admin usually handles it. The admin follows "Set up your account" in the docs, which lists the required permissions. Those steps start with subscribing in Google Cloud Marketplace and end with copying the workspace ID, a value that begins with `wrkspc_`. The admin then passes that ID on to the developers.

If your admin has already done this, ask for the workspace ID and move straight to giving your own account access. Should a setup step fail, the docs have troubleshooting guidance for account setup.